**Q: I figured that archiving a Claude API tunnel frees up its hostname, so I could create a new tunnel and land on the same one. Is that how it works?**

It isn't. In the Tunnels API, the `domain` that Anthropic assigns to an MCP tunnel is globally unique and never reused, even after the tunnel is archived. Archiving does not release the hostname to you or to anyone else.

Every call to `POST /v1/tunnels` allocates a fresh hostname. Because MCP server URLs are routed through a tunnel when their host is a subdomain of its `domain`, a replacement tunnel means URLs under the new value. The Tunnels API is in research preview and requires `anthropic-beta: mcp-tunnels-2026-06-22`.